**Where can I find the rate limits that apply to my organization on the Claude API? I'd also love to script this instead of clicking around.**

For a quick look, open the Rate limits page in the Claude Console at `platform.claude.com/spending/rate-limits`. It displays your organization's current limits and its tier. One caveat: on Claude Platform on AWS and on Claude Models on Google Cloud (Anthropic managed), the page labels every organization **Custom tier**, regardless of its actual usage tier.

For scripting, use the Rate Limits API. It lets your code read your limits, and it can also set limits on workspaces.